**Q: My dev authorization server publishes metadata with an `issuer` that doesn't match its URL. Is there a harmless toggle in the MCP Inspector to accept it anyway?**

A toggle exists, but it is not harmless. Setting `oauth.skipIssuerMetadataValidation` to `true` in the server's catalog entry makes the MCP Inspector accept authorization-server metadata whose `issuer` does not match its URL. Doing so weakens a security check.

The default is `false`, which leaves the check in force. Only `true` is written to the catalog file, so an entry the Inspector has saved shows this field only when the check is relaxed. The setting is per server and affects just the entry that carries it.